**I've set up a few Claude plugins before, and I assumed Control your Mac comes with a whole set of tools, maybe one for apps and another for settings. Is that how it's built?**

No. The Control your Mac plugin on the Claude marketplace lists exactly one tool, and its name is `osascript`. There is no separate tool for applications and another for system settings. The `osascript` tool executes AppleScript commands, and running those commands is how the plugin automates tasks on macOS systems. The two kinds of request that the listing gives as examples, controlling applications and changing system settings, therefore both go through that same `osascript` tool.